Although access and billing run through AWS, the AWS quota systems are not where throughput is set for Claude Platform on AWS. Anthropic controls rate limits itself and groups them into fixed steps, each with its own monthly spend cap. Going up a step lifts the rate limits as well as the cap. These steps are called usage tiers. An organization planning rapid growth on a model also faces a cap on how quickly its token usage can climb, known as a ramp limit.